While reviewing where her Claude account is logged in, Amara, a physiotherapist living in a small town, sees the name of the larger city next door. She expected her own town and wonders what the place name really tells her.

The Location field in Claude's Active sessions list (Settings > Account; "Where you're logged in" in the updated Settings layout) is an approximate geographic location, worked out from the session's IP address. It is an estimate and not a precise position. Amara can read it together with the entry's device and browser and its last-used time to judge whether the login is hers. If a location is one she truly doesn't recognize, she should terminate that session right away and consider changing her password.